Only employees touch the bid-estimating assistant at a construction firm, and the firm already has terms under which Anthropic doesn't keep its prompts. The developers want a newer Claude model for the assistant while leaving those terms in force.

Their terms are a legacy zero data retention (Legacy ZDR) arrangement. The obstacle is that Covered Models (Claude Fable 5.2, 5.1 and 5, Claude Mythos 5.2, 5.1 and 5, and Claude Opus 5.6) require 30-day retention unless the organization qualifies to use them with zero data retention.

An organization that already has Legacy ZDR can apply for a data retention exemption, which is for using supported Covered Models under Legacy ZDR for internal use. The staff-only assistant matches that purpose. The application covers three routes: the Claude API, Claude Platform on AWS, and Claude Models on Google Cloud (Anthropic managed).